A production scheduler finished matching machines to the floor plan today and asks whether she must attach the drawing again tomorrow. In the Claude for Manufacturing daily-production-report skill, a saved floor layout rides the plant setup page, and any new task finds it with no file attached:

```
plant_setup.py find
```

That depends on the save having gone through. The skill has Claude say "saved" only after the `saved` step confirms it, and name the page when it does. Without the artifact tools, or if the page is refused, Claude says that the layout is in this task's `profile_path` (the plant profile's location) only and lasts only for this task. She can tell which case applies from the reply: a named page means later tasks will find the layout.